Two abilities arrive unrequested when a `coordinator` agent in Claude Managed Agents (beta) becomes a `multiagent_20261001` agent, a type that Amazon Bedrock lacks. It can begin workflow runs, which run many agents in the background, and it can define subagents of its own. Either stays off if the same update disables it:

```json
"subagents": {
  "type": "enabled",
  "predefined_agents": [
    { "type": "agent", "id": "agent_01HqR2k7vXbZ9mNpL3wYcT" }
  ],
  "inline_agents": { "type": "disabled" }
},
"workflows": { "type": "disabled" }
```

The controlling settings, enabled when omitted, are `workflows` and `subagents.inline_agents`.